**Q: We redeploy several times a day, which kills our Node workers. What happens to Claude Managed Agents custom tool calls in flight if we use the reference loop?**

The new process can pick them up. The TypeScript reference custom tool loop (`@anthropic-ai/sdk` 1.19.0 or later) works out the state of every tool call from the session's own events, so it can reconnect after a dropped stream or start again after a process restart and see where each call stands.

One case needs work on your side. A tool that was still running when the process died runs again. If a deploy interrupts a tool that creates a ticket, the second run could create a duplicate unless the tool checks for the first one. Write each tool so that repeating it is safe.